Group-based Claude Code settings on Enterprise plans do not take effect on their own. Nothing changes until an Owner or Primary Owner switches the organization to group-based configurations, in which each group of members has its own server-managed settings. The switch is reversible, and those same roles can switch back.